**I assumed RUNBOOK.md in the Zoom plugin's Meeting SDK Windows skill is a mandatory part of the skill. Is that right?**

No. The runbook describes its own status in a short note near the top: it is "an operational convention (recommended), not a required skill file." The same note says that the skill's entrypoint is `SKILL.md`. So in the `meeting-sdk/windows` skill of the Zoom plugin, a partner-built Claude plugin in Anthropic's knowledge-work-plugins repository, the two files have different roles. `SKILL.md` is where the skill begins, while `RUNBOOK.md` is a recommended five-minute preflight checklist to use before deep debugging of a Zoom Meeting SDK integration on Windows.